The error tracker for a fitness studio's class-handout gallery groups failures by their text, and it now shows several separate issues. The developer is about to estimate each one as its own bug.

They are variants of one Claude Compliance API 404, raised for tool-generated files and artifact versions. The wording depends on the endpoint, the ID's form and what is missing:

| Endpoint | Message |
| --- | --- |
| Generated-file metadata | `Generated file not found` |
| Generated-file content | `Generated file content not found` or `File content not found` |
| Either generated-file endpoint | `File not found` or `Chat conversation not found` |
| Either artifact endpoint | `Artifact version not found` |

All carry type `not_found_error` and share one fix, which starts by looking up the originating chat with Get chat messages. The tracker should group on status code and `error.type`, because messages might be reworded.